A finance analyst uses Claude Desktop, connected to Claude Platform on AWS, in two ways. He has Claude run a weekly job on a timer, and he uploads spreadsheets to chats for deeper analysis. He wonders whether the provider's check of shell commands only concerns the sessions he watches live.

It reaches further than that. In Claude Desktop 19.39161.1 or later, Claude-tab sessions in **Manual** mode ask the inference provider to review Claude's shell commands and the sub-agents it starts, and that coverage includes a scheduled task's runs. It also includes a chat in which advanced file analysis is turned on. Both of the analyst's workflows therefore fall under the review. This holds even where `autoModeEnabled` is `false`, and no Claude Desktop setting switches the review off.